**Two seat types become one at the next Claude Enterprise renewal**

An organization that splits its people between a Chat seat and a Chat + Claude Code seat will see that split end when its Claude Enterprise contract next renews. The change is automatic and covers all users regardless of their current seat type. Someone on Chat and someone on Chat + Claude Code both end up with the same thing, a seat that includes Claude Code, Cowork, Chat and more, called the Enterprise seat.